**Previewing `agent.message` events from session deltas in PHP**

For previews of `agent.message`, PHP developers received a helper that accumulates session deltas on 2026-07-16. It was the session delta accumulator in Anthropic PHP SDK 0.37.0, the version that also introduced support for MCP Tunnels. Two weeks earlier, on 2026-07-02, version 0.36.0 had supplied a beta header for agent memory, whose exact value is `agent-memory-2026-07-22`.